**Can Claude in Word only see the file I have open? And is there any way to avoid retyping the same task instructions each time?**

Claude for Word supports two features that answer those needs. Connectors pull external context into your document, so the work isn't limited to what the file already contains. Skills apply reusable task recipes, which suits a job that you repeat.

Choose by what's missing: use a connector when Claude needs outside information, and use a Skill when you want a repeatable way of doing a task. General preferences such as tone have their own place, the Instructions field under Settings in the add-in sidebar. Claude for Word is the Microsoft Word add-in available on Pro, Max, Team, and Enterprise plans.